A fallback entry is one item in the list of models that Claude Platform's client-side fallback middleware (a beta SDK feature) retries a refused request on. It is also where a 400 error on the retry gets fixed. The retry carries the original request's settings, which the fallback model might not accept. Find the field that the error names, then set it on the fallback entry to another value, or to `null` to remove the field.